The `gha-deploy` rule below is a Workload Identity Federation (WIF) federation rule created with the Anthropic Python SDK, authenticated with an `org:admin` OAuth token. `issuer_id` names the registered GitHub Actions issuer, `match` restricts eligible JWTs by subject prefix and by the `repository_owner` claim, and `target` names the service account that minted tokens act as. The rule is enabled in one workspace, uses the `workspace:developer` scope, and sets `token_lifetime_seconds` to 600.

```python
client = anthropic.Anthropic()

rule = client.organization.federation.rules.create(
    name="gha-deploy",
    issuer_id="fdis_01ABCDEFabcdef0123456789XY",
    match={
        "subject_prefix": "repo:my-org/my-repo:ref:refs/heads/main",
        "claims": {"repository_owner": "my-org"},
    },
    target={
        "type": "service_account",
        "service_account_id": "svac_01ABCDEFabcdef0123456789XY",
    },
    workspace_id="wrkspc_01JwQvzr7rXLA5AGx3HKfFUJ",
    oauth_scope="workspace:developer",
    token_lifetime_seconds=600,
)

print(f"id: {rule.id}")
```